Hana's data team runs an agent that installs packages all day. She wants its shell commands to reach the package index without an approval each time, and she wants a file-sharing site kept off limits. The Python Agent SDK covers both with two lists in `SandboxNetworkConfig`, the `network` part of the sandbox settings:

```python
sandbox_settings = {
    "enabled": True,
    "network": {
        "allowedDomains": ["pypi.org"],
        "deniedDomains": ["files.example.com"],
    },
}
```

`allowedDomains` names domains that sandboxed processes can access without approval, and `deniedDomains` names domains they cannot access. Both are `list[str]` and default to `[]`. When the lists conflict, `deniedDomains` takes precedence.

Hana should know the allowlist's weakness. The built-in sandbox proxy enforces it by requested hostname and doesn't inspect TLS traffic by default, so techniques such as domain fronting can potentially bypass it.